**Q: I wrote `./plugins/my-plugin` as my plugin path in the Agent SDK, figuring it's relative to my source file. Is that how it's resolved?**

It isn't. In the Claude Agent SDK's `plugins` option, a relative path such as `"./plugins/my-plugin"` is resolved relative to the `cwd` option. Check what `cwd` is set to before relying on a path that starts with `./`.

The alternative is an absolute path, meaning a full file system path such as `"/home/user/plugins/my-plugin"`. You can mix the two forms in one list. In the TypeScript Agent SDK:

```typescript
import { query } from "@anthropic-ai/claude-agent-sdk";

for await (const message of query({
  prompt: "Hello",
  options: {
    plugins: [
      { type: "local", path: "./plugins/my-plugin" },
      { type: "local", path: "/home/user/plugins/another-plugin" }
    ]
  }
})) {
  // Handle messages
}
```